A different effort level on the fallback model is possible when redeeming a refusal's token under the fallback credit beta. Three platforms permit it: Microsoft Foundry, Claude Platform on AWS and the Claude API. Two situations withdraw the permission, namely a token issued from a message thread and a retry that must also omit `thinking` or `output_config.task_budget`. Outside those, the retry may set, alter or delete the top-level `output_config.effort`.